**Q: Agent file is at `custom/review/security.md`, listed in my plugin manifest. Expected `my-plugin:review:security`, got something shorter. Bug?**

That's the intended behavior in Claude Code. Subfolder names become part of an agent's scoped name when Claude Code finds the file by scanning the plugin's `agents/` folder. A file that you list in the `agents` field of the manifest, `.claude-plugin/plugin.json`, loads with the subfolder names left out.

```json
{
  "name": "my-plugin",
  "agents": "./custom/review/security.md"
}
```

This manifest gives you `my-plugin:security`, so neither `custom` nor `review` shows up in the name. Keep in mind that setting the `agents` key replaces the default scan of `agents/`.